The new workspace's ID goes on two kinds of requests when you set up Enterprise Frontier Safeguards (EFS) on Claude Models on Google Cloud (Anthropic managed). The first kind is the test requests, free of sensitive data, that open the setup check. The second is every later request that you want EFS to cover. EFS, which is in beta, applies to each request to each model in a workspace where it's turned on, so the ID that you test with is the one you go on using.